The Broken Link Checker plugin, according to its Claude marketplace listing, has Claude sort a website's dead links into groups by cause. For each one, the listing says, Claude reports three things: where it is, what is wrong and what to do. The plugin's output therefore pairs every problem with a location and a suggested action.